**Accuracy on tasks that depend on recent data**

Some tasks benefit from the most recent data available. For those tasks, Anthropic claims higher accuracy when Claude can reach the latest events and information on the internet. The company described the result as expanding Claude's knowledge base with real-time insights, so that answers rest on more current information. The feature behind this claim is Claude's web search, announced on March 20, 2025 for conversations with Claude 3.7 Sonnet.